**Q: Since the mcpdo daemon is local only, I assume anything that can open its socket can just send it commands. Right?**

That assumption is wrong. `mcpdod`, the background daemon behind the MCP Inspector v2 mcpdo tool, requires a bearer token on every request and has no unauthenticated request path at all. Reaching the socket or pipe is not enough without the token. The daemon compares tokens in constant time, and it rejects any request line larger than 1 MiB.

A mismatch is not handled quietly either. When a command presents the wrong token to a daemon that is alive, the command fails loudly, and it never replaces that daemon with a new one.